`compaction` became the door by which `/compact`'s printed output reaches `session.append` in Claude Code 2.1.333 (November 30, 2026). A door is the value a mod can match on to tell how something arrived at `session.append`. This was a breaking change: mods that match the output of `/compact` on door `command` no longer catch it.